A student in a civil rights clinic is unsure where the line sits: can Claude finish a document for filing, or supply a case to cite? The one-page reference card from the legal-clinic plugin, in Anthropic's claude-for-legal repository, answers this in its part on what Claude can and can't help with. It draws three lines: starting points yes, final work product no, authoritative citations no. A first draft or a research roadmap is therefore fair to ask for, while the finished document and the verified authority remain the student's work. The card comes from the plugin's `/ramp` onboarding skill:

```
/legal-clinic:ramp --card
```